`/change-request` is a command provided by the Palmate plugin for Claude. It asks Palmate for a change to the user's bot or project, and a request of this kind is called a change request. The Claude marketplace listing describes the command as "Ask Palmate for a change to your bot or project (a change request)".

```
/change-request
```